# Incident review: a currency-report Skill that could not fetch its rates

**Summary.** A team built a custom Agent Skill, a directory of instructions and scripts that Claude loads when relevant, to produce currency reports through the Claude API's Messages API. The script inside it could not do its job once deployed.

**What was set up correctly.** The team created and uploaded the Skill through the Skills API (the `/v1/skills` endpoints), which is the install route for custom Skills on the Claude API. Zip uploads belong to claude.ai, and plain directories with no upload belong to Claude Code. The request listed the Skill's `type` and `skill_id` in `container.skills`, next to an entry for the pre-built `xlsx` Skill, since pre-built and custom Skills are enabled in the same way. The code execution tool was included, as it must be for any Skill on the API.

**Cause.** The script first tried to install a package and then tried to download exchange rates from a website. Skills on the Claude API run inside the code execution tool's container, and that container is a sandbox. It cannot reach the network, and it does not allow packages to be installed at runtime.

**Fix.** The install step was removed, and the rates were bundled in the Skill as a resource file that the script reads from the filesystem.

**Question raised in review.** One engineer asked whether moving to a cloud platform would have changed the outcome. The Claude API details for Skills carry over to the cloud platforms that offer them, and the exceptions concern sharing scope and each platform's availability. On Microsoft Foundry, for instance, Skills work only on Hosted on Anthropic deployments, and `GET /v1/skills/{skill_id}/versions/{version}/content` is not supported there.